A 400 error on the Claude API after switching to `claude-opus-5-6` can come from the organization's data retention arrangement instead of a request parameter. The model needs data to be retained for 30 days, unless the organization qualifies to use it under zero data retention (ZDR). Claude Opus 5.6 is classed as a Covered Model, which the starting models in its migration path, such as Claude Opus 5.5, are not.